**Q: Writing one effort sweep script to reuse across Claude models. Can I hardcode a single list of levels?**

Build the list per model and per configuration instead. The effort levels a Claude model accepts depend on the model and on the `thinking` setting your request sends, so a single list may include levels that a given combination doesn't accept. Look up the accepted levels in the current effort parameter documentation and sweep only those, above the default as well as below. Have the script state effort explicitly on every request, including the baseline run. Defaults differ between models, so a request that omits effort can run at one level on one model and at a different level on another.